**When a token count fails over tools or MCP servers**

Requests to the Claude API's beta token counting endpoint, `POST /v1/messages/count_tokens`, can include tool definitions and MCP servers, and five error codes relate to them. The only one sent with a 403 status is `organization_mcp_servers_disabled`. The other four arrive with a 400: `mcp_server_name_invalid` on the MCP side, and `tool_reference_unresolved`, `tool_name_conflict` and `available_tools_limit_exceeded` for tools. Check `error.details.error_code` in the body to see which applies.